Before a proposed practice is checked against a privacy policy, it gets broken down into six questions. What data is collected or processed? For what purpose? Which vendors, partners or third parties are involved? Who are the data subjects? Is there any automated decision-making? Is a new disclosure to data subjects required? Claude is told to extract these answers from the user's description in direct query mode of the policy-monitor skill, part of the privacy-legal plugin in the GitHub repository anthropics/claude-for-legal.